`CLAUDE_CODE_GLOB_NO_IGNORE` controls whether Claude Code's Glob tool, which finds files by name pattern, honors `.gitignore`. By default Glob doesn't respect `.gitignore`, so gitignored files appear alongside tracked ones. To make it skip them, set this before launching Claude Code:

```
CLAUDE_CODE_GLOB_NO_IGNORE=false
```

The Grep tool, which searches file contents, works the other way. It respects `.gitignore` and skips gitignored files, and Claude searches one of them by passing its path directly.